Jonas writes technical manuals and uses Claude Code with a model that the tool doesn't recognize. He asks for very long drafts, long enough to be cut off at the output cap, and wants to know how much room a reply has once that happens.

Version 2.1.327 of Claude Code improved long replies on unrecognized models. A reply that is cut at 32,000 output tokens now continues with a limit of 128,000. Output tokens are the units in which the length of a model's reply is counted.

For Jonas, a draft that reaches 32,000 output tokens carries on under the 128,000 limit. The change applies to unrecognized models, which is his case.